A cloud engineer at a travel company doesn't want to wait for an alarm before learning that a setting is wrong or that someone is already inside. His team already uses an AI agent to look for flaws in its code. Anthropic's post "Preparing your security program for AI-accelerated offense" says the same kind of agent that can find vulnerabilities in source code can also hunt proactively in an organization's own environment. It searches across telemetry for two things: misconfigurations and indicators of compromise. For scheduling, the post says the hunt can run on the same cadence as the external attack-surface scan. The engineer could therefore pair the two jobs, examining the company's internal telemetry each time its exposed systems are scanned from outside.